A makerspace bot answers questions about its laser cutter and shows the line behind each rule. The developer put a list of approved materials in the document's side note and crammed revision details into its heading. Answers about materials never link to that list.

Citations in the Claude API draw only on text inside a document block's `source`. The optional `title` and `context` fields are passed to the model, here `claude-opus-5-6`, but are not used as cited content. The materials list therefore moves into `source`. Revision details fit `context`, which takes text or stringified JSON, because `title` is limited in length:

```json
{
  "type": "document",
  "source": {
    "type": "text",
    "media_type": "text/plain",
    "data": "Plywood and acrylic are approved. Stay with the machine while it runs."
  },
  "title": "Laser Cutter Rules",
  "context": "{\"revision\": 4, \"room\": \"Workshop B\"}",
  "citations": { "enabled": true }
}
```

The sentence about plywood and acrylic is now citable, while the revision number stays background information.